The `anthropic` crate is Anthropic's Rust SDK, and its support for Claude in Microsoft Foundry is switched on through a feature named `foundry`. The install step pairs it with `tokio`, which is added with the `macros` and `rt-multi-thread` features enabled.

```bash
cargo add anthropic --features foundry
cargo add tokio --features macros,rt-multi-thread
```